Access to academic research and publications is the purpose given for one of the plugins in the Claude marketplace. According to the marketplace listing, that access comes through an MCP server called Scholar Gateway, and the listing credits the server to Wiley. Someone browsing Claude's plugins for academic research will find this one under the name Wiley Scholar Gateway, at claude.com/marketplace/plugins/wiley-scholar-gateway.